**Q: Do I have to paste all my background material into the prompt before Claude can write a document for me?**

Not if Claude already has access to it. With Claude Docs, Claude starts from the context it already has. When you ask for a doc, it can draw on your files, memory, projects, skills, and the apps you've connected, so you don't begin from a blank page.

A request can therefore point at existing material, for example: "Write an onboarding guide for new hires from the benefits deck in my Google Drive." If the content lives somewhere specific, name the file or connected app that Claude should use.